**An operator wants a different permission policy for one ongoing Managed Agents session. Will that change it for everyone who uses the agent?**

No. In Claude Managed Agents, permission policies can be changed on an existing session by passing `agent.tools` to `sessions.update()`. The change is a session-local override: it creates no agent version and does not propagate back to the agent object.

Two conditions apply. The session must be `idle`, and the array is a full replacement. Include every tool, the toolset's `configs` and each custom tool's `permission_policy`, or the policy reverts to `always_allow` and the web tools come back on. This Python example suits a session that has only the toolset and no per-tool `configs`:

```python
client.beta.sessions.update(
    session.id,
    agent={"tools": [{
        "type": "agent_toolset_20260401",
        "default_config": {"permission_policy": {"type": "auto"}},
    }]},
)
```